**Questions and Answers About Turf's Commands**

*What is Turf?*
Turf is an infrastructure-as-code tool, meaning one that manages infrastructure from configuration files. Its plugin listing in the Claude marketplace, at claude.com/marketplace/plugins/turf, calls it self-hosted and autonomous and says that it is built on OpenTofu.

*Which commands does the plugin include?*
There are three: `/turf:up`, `/turf:destroy` and `/turf:guide`.

*Turf is described as autonomous. Do these commands start by themselves?*
They do not. Each of the three commands runs only when the user types it.

*Where can a newcomer learn the tool?*
The learning command is `/turf:guide`. It provides a hands-on walkthrough of Turf built on real examples and proceeds one use case at a time. Typing `/turf:guide` is the only way that it runs.

*How is infrastructure removed?*
Removal is the job of `/turf:destroy`, which uses Turf to tear down the infrastructure that a configuration directory manages. It runs only when the user types `/turf:destroy`.

*How much does that command remove?*
Everything the directory is responsible for. The listing's wording is "Tear down all infrastructure a configuration directory manages, with Turf."

*Does Claude check with the user before a destroy?*
By default it does. With the Turf plugin, Claude asks the user before a destroy, although the user's AGENTS.md or CLAUDE.md file can change that default.